An employment lawyer is tempted to give vague answers during setup so she can get to the downloads faster, and she asks whether it really matters. In the `legal-builder-hub` plugin from anthropics/claude-for-legal, it does, because two features read from the profile that the cold-start interview writes: the starter-pack recommendation, which suggests an initial set of community skills, and the auto-updater's filtering.

According to the skill, a generic profile produces a generic starter pack, with skills that are plausibly useful but not matched to her actual practice. Saying what kind of lawyer she is and what she does most separates "here are all the skills other lawyers have built" from "here's the set that matches your work." The more specific her answers, the more the recommendations will feel like her own.